Organizations looking for a way to evaluate the security architecture of their own AI agent deployments can consult a framework that Anthropic published for that purpose. It carries an explicit limit: it provides no legal, compliance, or security assurance for any specific environment, and it represents Anthropic's current thinking. The document, which explains how Zero Trust applies to agent deployments in light of current threat vectors, is titled "Zero Trust for AI agents."